Priya has just started as a project coordinator at an architecture firm. Her colleagues already use Claude through the company's plan, and she doesn't want to end up with a separate account of her own. She types her work email into the Claude sign-up page and wonders whether she can get in with everyone else.

The feature for this is organization discovery. When a person begins Claude's sign-up flow with a work email address, it lets them find their company's existing Team or Enterprise plan organization and join it rather than creating a personal account. Depending on how the organization is configured, Priya either sends a request to join or is added automatically.

Two conditions apply. An admin must enable organization discovery first, and it isn't available to organizations that have single sign-on (SSO) enabled. With SSO, the firm's existing provisioning settings stay in effect.